**Q: I keep seeing "Content Writer Skills - Automations.app" mentioned. What is it, and where do I get it?**

Content Writer Skills - Automations.app is a plugin listed in the Claude marketplace on claude.com. It bundles 16 Agent Skills, described in the listing as practical content writing skills, and it can be added to Claude from its marketplace page with the "Add to Claude" link. Each skill handles one kind of writing or editing job. Examples include content-brief-builder for editorial briefs, content-fact-check for auditing the claims in a draft, and content-editorial-calendar for planning an editorial calendar.